# Questions and Answers: Claude Acting for You With a Saved Login

A saved login is a website username and password that Claude uses to sign in through its browser. The feature is in beta, rolling out gradually on Pro, Max, and Ultra plans in the US.

**Do I have to save my logins separately for Claude Duet?**
No. Claude and Claude Duet use the same set. In Claude Duet they work everywhere except the Android and Windows apps.

**Can Claude Duet sign in without a prompt?**
It can if the login's permission mode is "Always allow." After you send it a message, it can sign in without asking, even in tasks it starts for you. It may still ask for approval at times.

**Can a scheduled task sign in while I'm away?**
Yes, if the task uses the cloud browser and the login is set to "Always allow." You approve the login for that task once, on the web, in Claude for Mac, or in Claude for iOS, and subsequent runs usually don't ask. From then on Claude can sign in and act as you on that site. To end this, delete the task, remove the login, or change it to "Ask every time."

**Will my password show up in the chat?**
No, it goes to the sign-in page of the exact site you saved it for. Claude is kept from seeing password fields, though it may see a password that the site prints on the page. After signing in, it can see and use the site's contents.

**How is the stored login protected?**
Passwords are encrypted in transit and, with AES-256-GCM, at rest. Anthropic holds a distinct key for each login, plus the key that encrypts usernames.